**Q: What does a Claude API "usage tier" actually contain? One number or several?**

Several, grouped into two kinds. A usage tier is the set of limits that applies to your organization, and every tier has both of these:

- **Spend limits** set the maximum monthly cost of your API usage.
- **Rate limits** set the maximum requests per minute (RPM) and tokens per minute (TPM).

The first kind concerns money over a month, and the second concerns traffic within a minute. A plan for a new Claude API integration therefore has to fit a monthly cost ceiling, a request rate, and a token rate. Your organization's values are in the Claude Console, at `https://platform.claude.com/spending/spend-limits` for spend and `https://platform.claude.com/spending/rate-limits` for rate.